A friend at another company passed along a short Python script that registers an encryption key, checks it, and links it to a workspace. The recipient builds a shipping-label assistant on Claude Platform on AWS and wants to know whether the script applies to him.

The script follows the Admin API procedure for customer-managed encryption keys (CMEK): `client.organization.external_keys.create()`, then `client.organization.external_keys.validate()`, then `client.organization.workspaces.update()`. That procedure is for Claude Platform. Three products take a different route: Claude Enterprise, Claude Platform on AWS, and Claude Models on Google Cloud (Anthropic managed). Customers on any of them choose the CMEK setup page for their product and follow its steps.

So he sets the script aside and uses the setup steps for Claude Platform on AWS. A Claude Platform customer who simply keeps a key in AWS KMS is a different case, which the Admin API covers with `"type": "aws"`.